The Mermaid Chart plugin, a Mermaid diagram plugin offered in the Claude marketplace, provides seven tools. Its listing names them in this order:

- `display_mermaid`
- `list_personal_diagrams`
- `save_diagram`
- `update_diagram`
- `repair_diagram`
- `sign_in`
- `get_diagram_by_url`

These are the tools that come with the plugin when it is added to Claude.